**Q: Is the planner-plus-cheap-workers approach only for web search? We mostly go through logs and big repositories.**

No, web research is just the example that the Claude Cookbook notebook of July 2, 2026 uses. The orchestrator pattern, in which a big model plans and synthesizes while small models execute, has the same economics for any workload where a cheap model can do the token-heavy leg. Log analysis and codebase sweeps both qualify, and so does document review. The condition to check is whether the bulk reading can go to the cheaper model, leaving the frontier model with planning and judgment. In Claude Managed Agents (beta `managed-agents-2026-04-01`), you build such a team by giving the orchestrator agent a `multiagent` block that lists the cheap worker agent.